Code intelligence is one of the five categories of tools in Claude Code, next to file operations, search, execution and web. It lets Claude see type errors and warnings after it makes edits, jump to definitions, and find references. This category carries a condition: it requires code intelligence plugins, so those plugins are needed before Claude Code can use these capabilities.